A developer at an insurance brokerage wants Claude to re-key quotes into an old desktop program that has no integration points. Her first plan is to hand the job to an agent in Claude Managed Agents. That plan needs changing, because Managed Agents does not offer the computer use tool, the Claude Platform feature that gives Claude screenshots plus mouse and keyboard control of a desktop.

The tool is offered through the Messages API instead. She sends requests to `/v1/messages` with the `computer` toolset or tool declared, and its status is available or beta depending on the model. For the toolset version, one entry in `tools` is enough:

```json
{"type": "computer_toolset_20260801"}
```

That entry gives Claude 17 member tools, including `screenshot`, `left_click` and `type`. Her own application executes each call in an environment she controls.